Seeing which files belong to a particular Managed Agents session means scoping the file listing to that session's ID. Java code using the Anthropic SDK passes the ID as the scope, includes the `managed-agents-2026-04-01` beta, and walks every entry through the auto-pager on the returned page. The request is a `com.anthropic.models.beta.files.FileListParams` built with `scopeId` and `addBeta`, sent to `client.beta().files().list`.

```java
var params = FileListParams.builder()
    .scopeId(session.id())
    .addBeta("managed-agents-2026-04-01")
    .build();

var page = client.beta().files().list(params);
for (var entry : page.autoPager()) {
    System.out.println(entry.id());
}
```